**Q: Our support bot only needs short answers. When a refused request goes to a second Claude model, can I rein in just that model's output?**

Yes, the limit can be set per attempt. Server-side fallback, the beta feature (header `server-side-fallback-2026-07-01`) that has the Claude API retry a refused request on another model, takes its models from the `fallbacks` field. On a model's entry there, set `max_tokens` or `output_config.effort` to limit what that fallback model writes.

This caps spend because the attempt that answers is billed at the prices of the model that ran it. Afterward, the fallback attempt's `output_tokens` in `usage.iterations` shows how much that model actually wrote.